Registering a listener for chat events in a Zoom Meeting SDK app is done with `SetEvent(IMeetingChatCtrlEvent*)`. Composing a message starts with `GetChatMessageBuilder()`, which hands back an `IChatMsgInfoBuilder`, and sending it uses `SendChatMsgTo(IChatMsgInfo*)`. These three methods, along with `GetChatStatus()`, belong to `IMeetingChatController`. The Zoom plugin for Claude uses them in its Windows example, where `g_chatController` points to that controller, `g_chatListener` is the listener and `msgInfo` is a built message:

```cpp
SDKError err = g_chatController->SetEvent(g_chatListener);
```

```cpp
IChatMsgInfoBuilder* builder = g_chatController->GetChatMessageBuilder();
```

```cpp
SDKError err = g_chatController->SendChatMsgTo(msgInfo);
```